Sending an already-saved write to a Claude organization's IP allowlist a second time, through the beta Admin API, has no effect provided that the list wasn't changed by anything else. An outright refusal is also clear-cut, since none of the request is stored. The unclear cases are those in which an earlier attempt may have gone through, and there you should let a few seconds pass and read the list before a retry. They are a timeout, an automatic retry, and a failed read, failed save or unconfirmed save, which the API reports as 503.